**`anthropic.sessions.resources.*` span names**

Five OpenTelemetry spans from the Claude API and the Anthropic SDK correspond to the session resource endpoints of the Sessions API, as listed here.

| Span | Endpoint |
| --- | --- |
| `anthropic.sessions.resources.add` | `POST /v1/sessions/{session_id}/resources` |
| `anthropic.sessions.resources.list` | `GET /v1/sessions/{session_id}/resources` |
| `anthropic.sessions.resources.retrieve` | `GET /v1/sessions/{session_id}/resources/{resource_id}` |
| `anthropic.sessions.resources.update` | `POST /v1/sessions/{session_id}/resources/{resource_id}` |
| `anthropic.sessions.resources.delete` | `DELETE /v1/sessions/{session_id}/resources/{resource_id}` |